After two hackathons, the Anthropic organization at Kwame's marketing agency is full of add-ons that nobody remembers building. As the agency's only administrator, he wants a Rust script that shows him everything and then removes the items he marks as abandoned.

Two methods for organization plugins in the Anthropic Rust SDK cover the cleanup. First, `client.organization().plugins().list(PluginListParams)` calls `GET /v1/organizations/plugins` and returns `Page<Plugin>`, which gives Kwame the inventory to review. Then, for each abandoned entry, `client.organization().plugins().delete(PluginDeleteParams)` calls `DELETE /v1/organizations/plugins/{plugin_id}`.

```rust
// list_params: PluginListParams; awaiting yields Page<Plugin>
client.organization().plugins().list(list_params).await

// delete_params: PluginDeleteParams; awaiting yields DeletedPlugin
client.organization().plugins().delete(delete_params).await
```

The delete call returns `DeletedPlugin` rather than `Plugin`, so his script handles that result as a separate type.